"How long will this keep working?" asks a hotel chain that is about to sign for lobby check-in kiosks. The vendor's engineer built the kiosk assistant on Claude Haiku 5.5 (`claude-haiku-5-5`) and has been guessing at its lifespan from how often new versions appear.

Guessing is unnecessary, because Anthropic publishes the lifecycle status and retirement commitments of every Claude model on the Model deprecations page of the Claude Platform docs:

https://platform.claude.com/docs/en/about-claude/model-deprecations

For Claude Haiku 5.5, retirement is not sooner than October 7, 2027. That wording sets the earliest possible date, and it doesn't announce a shutdown on that day. The engineer can give the hotel chain this commitment, check the page again when planning releases, and use the migration guides when the kiosks move to a newer model. A retired model may still be available on other cloud platforms.